Silence or a closed connection says nothing about whether a Claude Managed Agents turn (beta) has finished. The event stream can close early, and it can fail with an exception while the turn is still open. The user message stays as sent: the client doesn't repeat it, and it opens a new stream to catch up instead. C# code should be ready for both kinds of early stop, including the stalled stream, which surfaces as `TaskCanceledException`.